**The connector object**

The List Connectors endpoint of the Claude API (`GET /v1/organizations/connectors`) describes each remote MCP server that an organization has added for its members as a connector object. The endpoint belongs to the Connectors API, a beta for Claude Enterprise organizations only, which excludes Claude Platform (Claude Console) organizations and organizations with HIPAA readiness enabled.

Every object in the response's `data` array has thirteen fields: `id`, `created_at`, `created_by`, `directory_connector`, `enabled`, `installation_source`, `managed_auth`, `name`, `tool_policies`, `type`, `updated_at`, `updated_by` and `url`. The value of `type` is always `connector`. Four of the fields hold nested structures.

*Actors.* `created_by` records who added the connector, and `updated_by` records who last changed its own settings. When that actor is a member of the organization, the field holds an object whose `type` is `user_actor`, shown here with placeholder values:

```json
{
  "email_address": "email_address",
  "name": "name",
  "type": "user_actor",
  "user_id": "user_id"
}
```

Either field can also hold an `api_actor` (an Admin API key) or null, and `created_by` can hold a `system_actor` (an automated Anthropic process).

*Directory listing.* `directory_connector` describes the listing in the claude.ai connector directory that the connector was added from. Its `type` is `directory_connector`, and its other fields are `id`, `description`, `directory_url`, `name` and `url`. A custom connector, added by URL, has null in this field.

*Tool policies.* `tool_policies` is an array that states the most the owner lets members allow for each tool. Each entry pairs a `tool_name` with a `max_permission`, as in `{"max_permission": "allow", "tool_name": "tool_name"}`. The permission is `allow`, `ask` or `blocked`, and the name `*` marks the connector-wide default.